The Access Transparency transparency log (beta, Anthropic's Compliance API) proves that the leaf fields of an event you hold, meaning the fields serialized into its log entry, are byte for byte what Anthropic committed. It also proves that no event can be inserted into history you have already verified. Verification against a checkpoint (a signed summary of the log) that you hold fails if a committed event is later deleted or rewritten, or if you are served a different history than before.